**Two practices for a better draft from Claude Cowork**

Adding an example to match and asking for flagged uncertainty both improve a role spec draft from Claude Cowork. For the first, drop an example you like into the working folder, the folder Cowork reads from, and Cowork matches its structure and voice. For the second, add "flag anything you're not confident about" to the prompt, which shows you where to look first when you review the draft.